**Reading the type of an API error and the details of a stop in Python**

Python code that needs the type of an API error can read it from a field that Anthropic's SDK added on 2026-03-31: release 0.87.0 put an error type field on `APIStatusError`. Code that wants structured stop information on a message response depends on the release that followed on 2026-04-01. That release, 0.88.0, introduced the structured `stop_details` on message responses.